A reasoning panel fed by Claude Haiku 4.5, Sonnet 4, Sonnet 4.5 or Sonnet 4.6 got its summaries without a display setting, because summarized thinking is the default on those models. Point the same Messages API code at Claude Sonnet 5.6 and the panel goes blank: each `thinking` block holds a signature but no words, so reasoning and between-tool-call progress updates both stay hidden. Summaries return once the thinking configuration sets `display` to `"summarized"`:

```json
"thinking": { "type": "adaptive", "display": "summarized" }
```